Just-in-time (JIT) access, as Anthropic's Zero Trust for AI Agents guide describes it, grants an agent permissions only when needed and revokes them immediately after use. Agents request credentials for specific operations, scoped to specific resources for defined durations, instead of holding standing access. If agent infrastructure is compromised, the attacker finds no cached credentials to steal. Token lifetimes should be measured in minutes rather than hours or days.